**Q: Higher effort always means a better score on Claude, right? I figured I'd test low and high and interpolate.**

That assumption doesn't hold. Effort curves, the way eval score changes as you raise the effort setting, are specific to each Claude model family, and they are not always monotonic. Measured cases include a model family where medium effort beat high effort. Another measured score curve had a knee that sampling only the endpoints cannot see. Testing just low and high would miss both shapes, since the interesting behavior sat in between. It also follows that a curve you measured for one family can't be carried over to another. When you search for a cheaper configuration, measure the effort levels on your own eval for the family you are considering.